**Q: If I call `defineSlideMaster()` four times in `pptxgenjs`, I get four slide masters, don't I?**

No, the name is misleading. According to Anthropic's `pptx` skill in the anthropics/skills repository, `defineSlideMaster()` creates a slide layout rather than a master. Each call produces one `slideLayoutN.xml` file, so four calls give you four layouts. All of them sit under a single master, which you cannot change.

The skill extends this to how Claude describes its work: when talking to the user, Claude is told to call these objects layouts, even though the function name contains the word "master."